A freelance web developer handed three unrelated client fixes to Claude Code as background sessions. To see how they were going, he kept a handwritten list and tried to remember which one might be waiting on an answer from him.

Agent view replaces that list. It is a Claude Code screen for dispatching and monitoring sessions that run in the background, and it is currently a research preview. He opens it from the terminal:

```bash
claude agents
```

A single screen then shows every session, the state each one is in, and which of them need his input. That suits independent tasks like his: he can hand them off, check status at a glance, and step in only when a session asks for him. Running several sessions at once multiplies token usage, so he keeps that cost in mind.